Certified queries in Claude Data turn on by default for most Claude Enterprise organizations on January 6, 2027, according to Anthropic's Claude changelog. The date applies to most Enterprise organizations, not all of them. It also concerns certified queries alone, meaning the official queries a data team has approved so that new dashboards can reuse them. Live sharing, the feature that became generally available alongside them, stays off by default on Enterprise plans.